An engineering lead at an agency maintains client projects scattered across several hosts: a front end on Vercel, a database on Supabase, and some services on AWS. Before trying a new monitoring tool with Claude, he needs to know whether it can take in logs from all of these places.

Sazabi, an AI-native observability and security platform with a connector in the Claude marketplace, names his providers directly. According to its listing, Sazabi connects to 80+ log sources, including Vercel, AWS, GCP, Cloudflare, Supabase and OpenTelemetry. All three of his platforms appear among those six named examples. Since the listing says Sazabi ingests logs and traces from across a user's stack, those sources supply the production data that Claude can work with through the connector.